A publishing tool runs long manuscript checks in the background. Its developer adds backup models so that a refused request can be tried elsewhere, and requests immediately start failing with a 400 error.

Server-side fallback in the Claude Messages API works with async tools, within limits. The limits apply to any request that has the wait tool, a running result (for a call in progress), or a late result (sent afterward). In such a request, every model named in `fallbacks` must support async tools. A single listed model without that support makes the request return a 400 error.

The developer checks each entry in `fallbacks` and removes those that lack async tool support. Moving the fallback logic into the app doesn't lift the requirement, because a model chosen by client-side fallback must support async tools too.